**Worked example: a study schedule for the Claude Enterprise deployment course**

Priya, an IT administrator, wants to work through the Claude Academy course "Deploying Claude Enterprise with confidence" over one working week. The day-by-day split is her own choice, but she keeps the course's order. Its seven parts are The plan, Structure & Identity, Access, Governance, Spend, Visibility, and Your rollout.

**Monday.** She starts with The plan, the opening part.

**Tuesday.** She takes the second and third parts together, four lessons in all. Structure & Identity gives her "One organization or many" and then "Your groups". Access follows with "Surfaces each group gets" and "Connectors". Pairing them puts the two lessons with "group" in the title back to back, since "Your groups" ends one part and "Surfaces each group gets" begins the next.

**Wednesday.** Governance and Spend, the fourth and fifth parts, fill the day.

**Thursday.** She covers Visibility, the sixth part.

**Friday.** She reaches Your rollout, the seventh and final part. It has two lessons, "How the decisions connect" and "When a new product arrives". The course quiz comes directly after the second of these.

Priya needs to reserve time for only one quiz, because the course has a single one, labeled "Quiz 1 of 1". Claude Academy lists it at 10 minutes, so she adds a 10-minute slot at the end of Friday. The item after the quiz is the completion badge, which is the last entry in the course.